A summary from Claude of a journal's AI rules works as a pointer to the relevant passages and does not replace the journal's own text. The scientist therefore opens the policy and locates every passage Claude quoted. One reading is not enough either, since such rules are revised frequently, so each new submission calls for a fresh look. This guidance comes from AI Fluency for Scientists, a beta course on Claude Academy.